A three-person startup making a recipe-planning app has a Claude Console organization with no parent organization above it. The founder wants a log of organization activity, follows advice to create a Compliance Access Key, and finds that this isn't possible.

An organization without a parent is a standalone Claude Console organization. It cannot create a Compliance Access Key (`sk-ant-api01-...`), so any Claude Compliance API error fix that requires one does not apply to it.

The startup can still query the Activity Feed, `GET /v1/compliance/activities`. The credential for that is a Console Admin API key (`sk-ant-admin01-...`) created while the Compliance API was enabled. Order matters: a key created while the API was not enabled lacks the `read:compliance_activities` scope and gets a 403. The founder should enable the Compliance API first, then create the Admin API key and send it in `x-api-key`.